**Detecting a failed browser call in your own loop**

*I wrapped `browser.tool_result(call)` in try/except to spot failed clicks, but the except branch never fires when my driver raises. What am I missing?*

Failed calls come back as results. In the beta browser toolset of the Anthropic Python and TypeScript SDKs, a `ToolError` or an ordinary exception from a driver member becomes an error result, so check its `is_error` field:

```python
result = browser.tool_result(call)
failed = bool(result.get("is_error"))
```

```typescript
const result = await browser.toolResult(call);
failed = result.is_error === true;
```

Here `browser` is your toolset instance and `call` is one of its `tool_use` blocks. Once `failed` is true, answer the turn's later calls without running them, as the browser use tool requires. `ToolsetUsageError` is the exception: `tool_result` doesn't catch it, so it reaches your code.